Mobile connections drop often for a farm-management app used in the field, so its backend repeats steps that may have failed. The developer worries that announcing the `log_irrigation` tool twice will corrupt the chat, and has started building a ledger to prevent duplicates.

With the Claude API beta `inline-tools-2026-09-15`, a tool is defined mid-conversation by appending a `role: "system"` message with a `tool_addition` block that carries the full definition. When the name matches an existing tool, three outcomes are possible:

- An identical definition changes nothing, so it is safe to resend on a retry.
- A different definition, such as `log_irrigation` with a new field in `input_schema`, replaces the tool from that message on.
- A different type of tool under the same name returns a 400.

The ledger isn't needed for exact repeats. The retry does have to send the same definition, or it acts as a replacement.